# Scenario: local sessions are disabled on a managed laptop in Claude Desktop

Priya opens the Code tab in Claude Desktop on her work laptop. In the environment selector, the control that chooses where Claude runs, the entry for her computer is gray. Its tooltip reads **Disabled by your organization**.

**What it means.** Her administrator has turned off local sessions. On Windows, the WSL entry is grayed out in the same way; WSL's availability on managed devices is governed separately.

**What else she notices.**

* A new session defaults to the first SSH connection, if one is configured.
* Trying to continue one of her existing local sessions brings up a message that local sessions aren't available on this device.
* Selecting a saved local environment produces this error:

```
Couldn’t switch environments: the Local environment isn’t available anymore.
```

**Her options.** She can pick an SSH environment, pick a cloud environment, or contact her IT team.

**Going to the cloud.** Priya opens the environment selector, opens the **New environment** dialog, and selects **Cloud** when the dialog asks where the environment runs. To change or archive this environment later, she hovers over it in the selector and clicks the gear icon, which works for environments that are her own.

She starts a long refactoring task and closes the app. The cloud session carries on in the background. Its usage counts against her subscription plan limits, and there is no separate charge for compute.